**Claude Opus 5.5 and Claude Sonnet 5.6 as destinations**

Claude Opus 5.5 reads thinking blocks, the reasoning from earlier turns, written by itself, Opus 5, Sonnet 5.5, and Haiku 5.5. Claude Sonnet 5.6 reads those four and adds its own. Both are unable to use blocks from Claude Opus 5.6 or from any Claude Fable or Claude Mythos model. Between the two, compatibility runs in a single direction: Sonnet 5.6 reads Opus 5.5's blocks, while Opus 5.5 can't read Sonnet 5.6's.